To gain the use of Anthropic's Claude models on Amazon Bedrock, a person has to ask for them. A developer planning to work with Claude through Amazon Bedrock, for example, would open the platform's console and submit a request there. This step is known as requesting Claude model access, and it takes place in the Amazon Bedrock console.